A chief financial officer at a staffing business notices that her interviewing team is one of the biggest lines in the budget, yet screening volume cannot drop. She looks for a case where a company kept volume steady with fewer interviewers.

Legal Soft is such a case, as told in Anthropic's article "Building AI agents for startups" from November 2025. Legal Soft used Micro1's Claude-powered technical interview platform and streamlined its interviewing team from 33 to 12 staff members while maintaining 10,000 monthly candidate screenings. Anthropic reported that this saved over $400,000 annually in recruitment costs and improved EBITDA margins (earnings before interest, taxes, depreciation and amortization, relative to revenue) by 30%. Micro1 is a talent sourcing platform that conducts AI-powered interviews using Claude, so Legal Soft reached these results as Micro1's customer.